Expect the managed identity's object ID twice, in `sub` and `oid`, when you inspect the token that Anthropic checks for an AKS pod on the Entra-mediated path to the Claude API. Alongside them are `iss` (`https://login.microsoftonline.com/<TENANT_ID>/v2.0`), `aud` (the audience app registration's client ID), `tid` (the tenant ID), `azp` (the identity's client ID, same as `AZURE_CLIENT_ID`), `ver` of `2.0`, and `exp`. Managed identity workloads get the same claim shape. The token carrying these claims comes from Entra's `client_credentials` exchange, run in a labeled pod, and is not the projected file.